**Change request: turn on one extra browser member for the public-site checker**

**Current state.** Our checker uses the Claude API's browser use tool on Claude Opus 5.6 to visit public product pages in a browser that our own application runs. The `tools` array contains a single entry that has no `name`, and requests carry no beta header:

```json
{"type": "browser_toolset_20260801"}
```

With that definition, four member tools (the toolset's individual actions) stay disabled, because they are off by default: `javascript_exec`, `file_upload`, `read_console` and `read_network`.

**Request.** Enable `javascript_exec` through the entry's `configs` map:

```json
{"type": "browser_toolset_20260801", "configs": {"javascript_exec": {"enabled": true}}}
```

**Review criteria.** A default-off member should be enabled only when the executor, our code that carries out Claude's actions, implements it and the task needs it.

| Member | Executor implements it? | Task needs it? | Decision |
|---|---|---|---|
| `javascript_exec` | Yes | Yes, for a check that runs script in the page | Enable |
| `read_console` | Yes | No | Leave off |
| `read_network` | No | No | Leave off |
| `file_upload` | No | No | Leave off |

**Risk.** Script run through `javascript_exec` has the page's full privileges, so the member belongs only in sessions that hold no credentials. The public-site checker never signs in, which satisfies that condition.

**Out of scope.** A second job checks pages behind a login using a signed-in session. That session holds credentials, so its tool entry remains `{"type": "browser_toolset_20260801"}` with no `configs`. The two jobs must not share one definition after this change.

**Outcome.** Approved for the public-site checker only.